Adopting the design of Claude for commerce, an open-source blueprint for commerce agents on Claude, does not have to mean scaffolding a fresh project. If your store has its own agent running today, the blueprint's Claude Code plugin can map it, set it beside the reference for comparison, and convert whichever parts you select. For that situation, use this command rather than `/scaffold-commerce-agent`:

```
/review-commerce-agent
```